Message Batches, Models and several Admin API endpoints of the Claude API paginate with their own cursor scheme. Their requests take `after_id` or `before_id`, and their responses return `has_more`, `first_id` and `last_id`. These fields are used instead of the `page` parameter and `next_page` field found on most Claude Managed Agents (beta) list endpoints. Code that lists both agent sessions and message batches therefore deals with two separate sets of pagination fields.